An administrator of Claude Desktop on third-party (3P) who has `disableNonessentialServices` turned on can still offer designs and slide decks made with Claude, and the loss is videos. As for hosts to allow, only two cases call for any: playing videos on slides needs the video sites, and supplying brand and style templates (design systems) needs the organization's plugin marketplace. Outside those cases, nothing has to be allowed for Design and Slides.